**Counting cache writes, cache reads, input and output tokens**

To see how many tokens a Claude API request wrote to the prompt cache or read from it, inspect the reply message. Writes appear as `cache_creation_input_tokens` and reads as `cache_read_input_tokens`, next to `input_tokens` and `output_tokens`. In the Python code of the Claude Cookbook's latency notebook, each cache figure is followed by `or 0`, which turns an empty value into a zero that can be summed or priced. All four fields belong to the message's `usage` object.

```python
cache_write = message.usage.cache_creation_input_tokens or 0
cache_read = message.usage.cache_read_input_tokens or 0
print(message.usage.input_tokens, cache_write, cache_read, message.usage.output_tokens)
```